`max_iterations` bounds the loop of the Claude SDK tool runner, the beta helper that repeats requests and tool calls. It is spelled `maxIterations` in C# and PHP, `.maxIterations()` in Java, and `MaxIterations` in Go. Alongside it, modify the runner's state only conditionally, so the loop can still exit when there are no tool calls. A Python example, with `get_weather` as a tool you defined:

```python
runner = client.beta.messages.tool_runner(
    model="claude-opus-5-6",
    max_tokens=1024,
    max_iterations=10,
    tools=[get_weather],
    messages=[{"role": "user", "content": "What's the weather in San Francisco?"}],
)
```